**The `product` dimension on Get Plugin Usage**

`product` is a dimension for both `filter[]` and `group_by[]` on the Claude API endpoint `GET /v1/organizations/analytics/plugins`. It takes only three values: `chat_cowork_unified`, `claude_code` and `cowork`, the only surfaces with plugin attribution. When used in `filter[]`, the value `chat_cowork_unified` is accepted only where Chat and Cowork unified (Cowork's features inside claude.ai chat) is available.

```
GET /v1/organizations/analytics/plugins?date=2026-03-02&filter[]=product:claude_code
```